Claude Code 2.1.326 made dialogs and settings read more alike. Errors, warnings and confirmations in many dialogs now start with ✘, ⚠ or ✔. Loading lines, status rows, counts and durations were also made to look and read more alike. On/off settings now read `on` / `off` in three places: `/config`, `/memory` and auto mode setup.